**Middle names and `owner/*` entries after GitHub renames (Claude Tag API)**

A middle name is the second of three names that a twice-renamed repository has carried. The Claude Tag API accepts it in a Bundle repository update if the Bundle's stored name, saved at the last change to the list, wasn't updated between the renames. An `owner/*` entry is accepted similarly when another connected GitHub organization took the owner name. Both cases assume something else holds the name and that you're allowed to add it. The API is in beta and serves Claude Enterprise organizations only.